Markifact's Facebook Ads MCP, part of the Facebook Ads by Markifact plugin in the Claude marketplace, handles both building and managing ads, according to the plugin's listing. It builds campaigns, ad sets and ads for Facebook and Instagram. It also manages budgets, bids, audiences and creatives. The listing adds a condition that applies to all of this work: "Every change waits for your approval."